Twenty-four hours after you approve, the approval is over in every case. It can end sooner through inactivity: 30 minutes idle for the clipboard and system shortcuts, and 2 hours otherwise. These are the expiry rules that Claude Code 2.1.335, released on December 3, 2026, set for computer use approvals.